One shared runbook covers a parking-garage operator's three services, written in TypeScript, Java and Go. Under "tool-server data that Claude can't accept," it lists a single error name, and the Java and Go engineers never see it.

All three services use the Anthropic SDK's client-side MCP helpers, which convert Model Context Protocol (MCP) tools, prompts and resources into Claude API types. A conversion fails when the Claude API doesn't support a value, and the error depends on the language:

| SDK language | Error | Delivery |
| --- | --- | --- |
| Go | `UnsupportedValueError` | returned as an error |
| Java, C# | `AnthropicInvalidDataException` | thrown |
| Other languages with helpers, such as TypeScript | `UnsupportedMCPValueError` | thrown |

The runbook needs three entries, with the Go service checking a returned error value while the other two catch an exception. Possible causes are unsupported content types, unsupported MIME types and resource links.